After learning that any teammate could write a workflow that marks a pull request as approved, a startup's technical lead wants the approval status to come from something only he controls.

Anthropic's pr-review-crew quickstart provides this as a hard gate, the workflow file `gate.yml`. The crew's check `review-crew / people`, which counts human approvals, is otherwise set by the GitHub Actions app, and every workflow in the repository runs as that app. The hard gate moves the check to the repository owner's own GitHub App. He installs it by copying `ci/gate.yml` into `.github/workflows/`. The file alone isn't enough: he also makes and installs the App, stores its id, key and slug, sets `gate = "app"` under `[review]`, and pins the required check to that App.